AWS marked the arrival of Claude Sonnet 4.5 on Amazon Bedrock with an announcement on its blog. A developer who works with Claude on Bedrock's `bedrock-runtime` endpoint, which provides the `InvokeModel` and `Converse` APIs, and who wants to read or cite that announcement can open https://aws.amazon.com/blogs/aws/introducing-claude-sonnet-4-5-in-amazon-bedrock-anthropics-most-intelligent-model-best-for-coding-and-complex-agents/. The title that AWS gave the post is "Introducing Claude Sonnet 4.5 in Amazon Bedrock".